**Is `Fn::Select` a bug in Anthropic's CloudFormation template?**

*The deploy for my EFS bucket quit immediately and mentioned that function.*

That error means that the stack's name and the `RoleDigest` value don't match. When you set up Amazon S3 storage for Enterprise Frontier Safeguards (EFS, in beta), this mismatch stops the deploy at once, before anything changes. Go back to the **Connect storage** dialog in the Claude Console and run its command precisely as it appears, with no edits.

One situation calls for a different response. If you were updating a stack that has another name, leave that stack as it is and contact your Anthropic account team.